`samples/qt_libs/Qt/lib/` is where the Zoom Video SDK for Linux keeps its bundled Qt5 libraries, among the SDK samples. The second setup step in the Qt5 dependencies guide of the partner-built Zoom plugin (knowledge-work-plugins repository) copies everything in that folder, recursively, into the SDK library directory `lib/zoom_video_sdk/`. The command follows extraction of the SDK and the change into its directory.

```bash
cp -r samples/qt_libs/Qt/lib/* lib/zoom_video_sdk/
```